A `github_repository` resource mounts a GitHub repository into a Claude Managed Agents session. In the Python SDK it is an entry in the `resources` list of `client.beta.sessions.create`. The `url` identifies the repository, `mount_path` gives the location where it is mounted, `authorization_token` carries the GitHub token, and `checkout` selects what to check out, here the branch `main`.

```python
import os

resources = [
    {
        "type": "github_repository",
        "url": "https://github.com/owner/repo",
        "mount_path": "/workspace/repo",
        "authorization_token": os.environ["GITHUB_TOKEN"],
        "checkout": {"type": "branch", "name": "main"},
    }
]
```